**Sign-offs in an eval for a Claude-powered application**

The two sign-offs are review points at which the person who will rely on an eval approves its design. An eval here means a set of input examples, a way to run the Claude application against each input, and a way to grade each output. The first sign-off covers the input examples: the person confirms that these are the cases they care about. The second covers the grading method: the person confirms that the grades measure the right thing. Both approvals are always needed. Skipping them yields an eval that nobody trusts, however plausible its inputs and rubric look.